When a to-do item comes up partway through a conversation, Claude can record it as a task, then look it up and change it at a later time. Claude can also keep the day's plan up to date. These abilities come from connecting Taskaid, a personal task management and day planning workspace offered in the Claude marketplace and shared by every assistant that the user connects to it.